An application might call `claude-opus-4-8` for hard questions and `claude-haiku-4-5-20251001` for quick ones through the Claude Messages API. Both models support service tiers, yet prioritized capacity that was committed for Claude Opus 4.8 is not a commitment for Claude Haiku 4.5. The reason is that a Priority Tier commitment identifies a specific model version and does not cover every Claude model. These commitments are part of a legacy feature, and Anthropic has stopped selling them.